The "unlimited" setting for a Claude Enterprise spend limit removes the cap on spending, and Owners can choose it. It does not make usage free: all consumption is still billed. Billing for usage cannot be disabled at all, because usage-based pricing is a core part of the Enterprise plan, charged on top of the fixed seat fee.